`instrumentation-advisor` is an agent included in the Honeycomb plugin, which is listed in the Claude plugin marketplace. It is meant for users who want to improve their application's observability. The agent scans the code autonomously and analyzes the codebase against what Honeycomb actually receives from the application.